Three edits, applied in sequence, turn a refused Claude API output into something a fallback credit retry (beta) can send back. Unanswered client `tool_use` blocks, those with no `tool_result`, go first. Next goes any `fallback` block from a previous server-side fallback, unless the retry sends a `server-side-fallback` beta so it can stay. Last, a final `text` block loses its trailing whitespace. No refusal explanation needs removing: for a token that can continue the response, it sits in `stop_details.explanation` rather than `content`.